A platform engineer maintains repositories where the same task is written in many styles. The coding agent his team uses gives uneven results, and he suspects the mess is part of the cause.

Spotify's Niklas Gustavsson, Chief Architect and VP of Engineering, reported a matching pattern in the Office Hours interview with Anthropic's Boris Cherny. Spotify had been driving standardization, meaning more consistent code bases and more alignment on tools and frameworks. The investment was originally meant to simplify things for humans and make them more productive, and he said it carried over really well to agents.

His explanation, given without naming a model version, was that Claude finds inspiration from other code in Spotify's repos, and "if they look ten different ways, Claude is going to be more confused." Spotify saw that the more consistency it had, the better its agents worked.